Raw tool invocations and `done/total` counts were what a user once read when scanning background sessions in Claude Code. Version 2.1.205 swapped them for a one-line report written by the session itself, cut at 64 columns, and put a colored state word at the start of directory-grouped rows. One release later, v2.1.206 let that text use all the space left on the line, cutting it only where the terminal ends on the right. These are the row summaries of agent view, a research-preview feature.